At Tier 1 of its access ladder, where a vendor MCP server already exists, the custom-connector skill in Anthropic's Claude for Manufacturing plugin tells Claude to output setup instructions specific to that system, never code. They name exactly where in the vendor's admin console to generate credentials and what scope to request, which is read-only unless a write is genuinely needed. They say whether the customer's plan tier includes the MCP and what to do if it doesn't. They show where to enter credentials, with an explicit instruction not to paste them into the chat, and include a test call that shows real records back.